Customers of Ravi's bike repair shop will get video consultations inside a panel on his React site. He wants a join button that shows progress and reports failures.

The zoom-meeting-sdk-web skill (partner-built Zoom plugin, anthropics/knowledge-work-plugins) offers a production-ready React pattern for Component View, the embeddable option of the Zoom Meeting SDK for Web. It imports `ZoomMtgEmbedded` from `@zoom/meetingsdk/embedded`, creates the client once in a `useEffect` into `clientRef`, keeps the container in a `useRef<HTMLDivElement>`, and tracks `isJoining` and `error` with `useState`. A `useCallback` join function does the rest inside try/catch/finally:

```tsx
try {
  const response = await fetch('/api/signature', {
    method: 'POST',
    headers: { 'Content-Type': 'application/json' },
    body: JSON.stringify({ meetingNumber, role: 0 }),
  });
  const { signature, sdkKey } = await response.json();

  await clientRef.current.init({
    zoomAppRoot: containerRef.current,
    language: 'en-US',
    patchJsMedia: true,
    leaveOnPageUnload: true,
  });

  await clientRef.current.join({
    signature,
    sdkKey,
    meetingNumber,
    password,
    userName,
  });
} catch (err) {
  setError(err instanceof Error ? err.message : 'Failed to join');
} finally {
  setIsJoining(false);
}
```

Ravi supplies the backend `/api/signature` endpoint.